**Design note: which records live where in Claude Platform OAuth**

A team building customer billing on Claude Platform OAuth (in beta) needs to know what it owns and what the customer owns.

The starting point is the Claude organization, an organization account with Anthropic. Billing involves more than one: your company has its own, and each customer that links for billing has one too.

Three things sit in your company's Claude organization:

- **The OAuth app.** This registration identifies your product to `auth.claude.com`. It consists of a client ID, a name, a logo, a homepage, and redirect URIs.
- **User profiles.** Each is a record standing for one of your customers. The customer doesn't hold it, because it belongs to your organization.
- **Service accounts.** These are non-human accounts. The one that matters for billing is your app's operator service account, which your back end authenticates as in order to bill a customer.

A connection is the record of a link to your app, and its ID starts with `ocon_`. For a customer, it ties their Claude organization to one of your user profiles. A second kind, the sign-in connection, ties a person's Claude account to your app.

As an example, suppose a customer called Northwind links for billing. Northwind has its Claude organization, your organization has a user profile representing Northwind, and the connection joins those two. If Northwind's organization is already linked to your app through a different user profile, the redirect returns `user_profile_already_linked`.